The head of people operations at a growing company notices that her team answers the same questions about coverage and eligible expenses week after week. She wants a number for how much time could come back if something else took those questions. Anthropic's case study on Newfront, an insurance platform that uses Claude, gives one. Newfront's benefit assistant answers employees' benefits questions instantly and around the clock, and according to the case study it handles hundreds of thousands of inquiries annually. HR teams recover a full month of productivity per year because the assistant takes on routine questions that would otherwise reach them. Employees get 24/7 access to accurate benefits information in the process.